The organization setup wizard in Claude for Government is where **Seat tiers** and **Products** get completed when a tenant has more than one active organization. Each organization's owner works through those two steps in their own copy of that wizard, which describes both. The tenant setup wizard, used by tenant administrators to prepare a new deployment, includes the two steps itself only for a tenant with one active organization.